**`allowedAdminConsoleOrgUUIDs` in sessions that Claude Desktop starts**

`allowedAdminConsoleOrgUUIDs` is a list of organization IDs in a computer's managed settings, and standard Claude Desktop 19.9903.0 and later act on it for the sessions that the app starts. If an organization isn't in the list, the app limits that organization's server-managed settings. The sessions receive the restrictions in those settings. They don't receive the organization's environment variables, OpenTelemetry collector, plugins, or model.